**`code_verifier` stays out of the authorization URL**

The `code_verifier`, the random secret at the center of PKCE (Proof Key for Code Exchange), must never be placed in the authorization URL. Of the PKCE values, the Zoom plugin's guide in Anthropic's knowledge-work-plugins repository has the authorization request carry only `code_challenge` (the verifier's SHA256 hash) and `code_challenge_method=S256`. The verifier itself is sent only in the later token exchange.

```javascript
// ❌ WRONG: Including verifier in URL
authURL.searchParams.set('code_verifier', verifier);

// ✅ CORRECT: Only send code_challenge
authURL.searchParams.set('code_challenge', challenge);
authURL.searchParams.set('code_challenge_method', 'S256');
```